A designer hands over three candidate logos for a children's storytelling app that libraries connect their organizations to. The admin plans to upload each one to the live app, look at it, and walk away without saving if it looks wrong.

That plan assumes an upload waits for a save click, and for this app it doesn't. The app uses Linked billing (Claude Platform OAuth, a Beta Service), and its owner has invoiced billing, under which Anthropic invoices the organization for API usage and no prepaid credits are bought. For such an app, uploading a logo saves the change at that moment, and removing a logo does too. The Claude Console asks for no confirmation, runs no domain check and starts no Anthropic review. The admin should compare the candidates elsewhere and upload only the final choice.